A hobbyist named Tomás built a small server that lets AI applications look up public bus timetables over HTTP. Anyone may read the data, and he wonders whether he is obliged to add a sign-in step before calling it a proper Model Context Protocol (MCP) implementation.

He is not. The MCP authorization specification, version 2026-07-28, marks authorization as OPTIONAL for MCP implementations, so an open timetable server can leave it out entirely.

The answer changes if Tomás later adds saved routes that belong to individual riders and decides to restrict access. Once an implementation supports authorization and uses an HTTP-based transport, it SHOULD conform to the MCP authorization specification. At that point he should adopt the specified flow, which builds on OAuth 2.1, in place of a login scheme of his own design.